**`This call was refused: it, or a script it names, holds or reads the account's email address`**

Claude Code shows this refusal when a call contains or reads the account's email address, or when a script that the call names does so. To continue, ask Claude to retry without the address. This refusal isn't a security boundary, so don't rely on it as one.